**We want to show who collaborates on a Zoom clip and what comments it has, and let people remove either one. What should we request?**

Four granular OAuth scopes are involved, according to the reference in the Zoom plugin from Anthropic's knowledge-work-plugins repository. For Zoom Clips collaborators, `clips:read:list_collaborator` gets the collaborators of a clip and `clips:delete:collaborators` removes a collaborator from it. For comments, `clips:read:list_comments` lists a clip's comments and `clips:delete:comment` deletes a comment. Each scope also has an `:admin` variant. The singular and plural forms differ between the pairs: the collaborator read scope is singular and its delete scope plural, whereas the comment read scope is plural and its delete scope singular.